A product team that has to keep up with vast amounts of community feedback needs that material synthesized on a regular schedule. One developer tools company met the need with a report produced every week, for which Claude took in data from various sources and wrote a comprehensive account for the product team. Anthropic's case study describes this as the weekly community feedback reports workflow at Sourcegraph.